**Telling whether earlier messages are really being reused**

Hannah has been timing replies with a stopwatch to guess whether her language-practice chatbot benefits from prompt caching. The Messages API gives a direct answer in the `usage` field of every response.

A turn read from the cache if `cache_read_input_tokens` is greater than 0. Across a conversation, working caching has a recognizable pattern: the read count grows every turn, while the written count, `cache_creation_input_tokens`, stays small. Example numbers for three turns look like this:

| Turn | Read | Written | Not cached |
|---|---|---|---|
| 1 | 0 | 14,050 | 4 |
| 2 | 14,050 | 680 | 4 |
| 3 | 14,730 | 300 | 4 |

The first turn reads nothing and writes the conversation so far. The last column is `input_tokens`. Hannah can log `response.usage` in Python after each call and compare.